**Writing types for the Claude Code Analytics API response. Is the body a bare array of records?**

The body is a JSON object, not an array. A response from `/v1/organizations/usage_report/claude_code` has three fields at the top level. `data` is the array that holds the usage records. `has_more` is a boolean telling you whether further records remain. `next_page` is the cursor, a token you send back as the `page` parameter to fetch the following page.

In the documented example, where one record is returned and nothing follows, the object ends with these values:

```json
"has_more": false,
"next_page": null
```

Your type for `next_page` therefore has to allow `null`. Fields such as `date`, `actor` and `core_metrics` live inside each element of `data`, not at the top level.